**How to staff the foundation stage of an AI transformation**

"Lay the foundation" is Step 1 of Anthropic's Enterprise AI Transformation Guide, which draws on Anthropic's own work with organizational leaders. The step covers defining an AI strategy, driving alignment and setting up a clear AI governance framework. The actions below gather its advice on people.

1. **Consider which functions could host a pilot.** Engineering, legal, marketing, finance and customer support are the key and popular areas the guide lists. Teams at Rakuten, Intuit, Thomson Reuters and Amazon chose among such areas for their pilot projects when mapping high-impact use cases.

2. **Secure a senior sponsor.** The guide says successful change management begins with an AI steering committee, and that committee should include the CEO or another C-suite sponsor able to clear organizational obstacles.

3. **Fill the remaining committee seats.** Add functional leaders for their knowledge of operational realities, technology executives for their grasp of implementation requirements, finance representatives to track ROI and manage budgets, and legal or compliance leaders to establish governance frameworks.

4. **Find change champions at every organizational level.** Look for respected managers with influence over their peers, technical experts familiar with both legacy systems and AI capabilities, and early adopters enthusiastic about innovation.

5. **Include skeptics among the champions.** Their questions reveal legitimate implementation concerns, which is why the guide counts them in.

6. **Equip the champions.** Provide additional training and direct access to leadership. Give them recognition that elevates their status and lets the whole organization see their advocacy.